Moving an Android app to a newer Zoom Video SDK release calls for a fresh check of its ProGuard/R8 rules and its permissions. The instruction "Revalidate proguard/R8 rules and permissions whenever upgrading" appears in the Android Versioning and Compatibility reference, which belongs to the Zoom plugin for Claude in the GitHub repository anthropics/knowledge-work-plugins.